Halfway through a working session, Mei-Ling often brings a second project folder into scope, such as a shared design-tokens repository next to her web app. She would like some of her own automation to react at that moment, rather than only when the session starts.

Claude Code 2.1.219 added a hook for this event, named `DirectoryAdded`. A hook is automation that Claude Code fires when a particular event happens. This one fires after a new working directory is registered mid-session.

Two routes trigger it. The first is the `/add-dir` command, which Mei-Ling types herself. The second is the SDK's `register_repo_root` control request, which matters to anyone driving Claude Code from a program. Whichever route registers the folder, `DirectoryAdded` fires afterward, once the new working directory has been registered.